A research lab building a literature-review tool created its Claude workspace before it adopted Terraform. A developer wants that workspace under Terraform's management and has started typing out its settings by hand.

The Anthropic Terraform provider can import the workspace and generate the resource block. An `import` block names the address to use and the import ID. Each resource's reference page on the Terraform Registry shows its import ID.

```hcl
import {
  to = anthropic_workspace.research
  id = "wrkspc_01AbCdEf23GhIj"
}
```

This command writes the configuration:

```bash
terraform plan -generate-config-out=generated.tf
```

Generated configuration omits some values inside imported resources, namely secrets, skill files and sensitive URLs, and any that apply need adding in `generated.tf`. She then runs `terraform plan` to check the result and `terraform apply` to complete the import.